**A half-written reply that never finishes**

Support staff at a software company report a glitch: after they stop the agent mid-sentence, the chat bubble keeps its "still writing" animation forever. Olu, who owns the interface, uses Claude Managed Agents (beta) on Amazon Bedrock and reads the Stream Session Thread Events endpoint with `event_deltas[]` set, so he gets previews (`event_start`, `event_delta`) before each event arrives. His code closes a preview only when the final event appears.

That final event does not always come. A model request that ends early, because of an error or an interrupt, produces no final event. The request's terminal `span.model_request_end` event closes the preview instead. In Python, for an `agent.message` preview, Olu checks both:

```python
def closes_message_preview(event: dict) -> bool:
    return event["type"] in {"agent.message", "span.model_request_end"}
```

The animation now stops on interrupts and errors as well as on completed replies.